**Raising classification accuracy without fine-tuning**

A classifier built on Claude Haiku 5.5 can become more accurate with no fine-tuning if a few examples appear in its prompt. Choosing those examples at query time means each ticket is paired with the most relevant ones. Because the chosen examples resemble the new ticket, they help Claude separate categories whose meanings lie close together. According to the Claude Cookbook guide "Classification with Claude", these are the benefits that make retrieval-augmented generation (RAG) particularly effective for classification.